Two of a design reviewer's ribbed covers would not build, and she must decide whether the design is unworkable there or the model was simply constructed awkwardly. A note saying only that they failed tells her nothing.

The design-space-explore skill in Anthropic's Claude for Manufacturing plugin records a failed CAD variant as `status: regeneration_failed` with a specific `status_detail` naming which feature failed and why, where the tool reports it. The skill's example is:

> *"Rib fillets self-intersect at 5.0mm wall thickness with 4 ribs; feature Fillet3 failed to rebuild."*

A vague detail like "failed to regenerate" is, by the skill's account, barely better than omitting the row from the manifest, the run's list of variants. The specific feature and reason let the reviewer judge whether the design genuinely doesn't work at that extreme or the failure is an artifact of how the model was built.